A librarian is preparing a community talk about AI tools. An attendee has emailed ahead to ask what Anthropic, the company behind Claude, says about GDPR, the European data protection law. The librarian wants to summarize the company's position fairly, without guessing or overstating it.

The Anthropic Privacy Center answers this question directly. Anthropic says it approaches data privacy and security holistically. It assesses privacy laws and regulations from around the world together with the needs of its customers, and it does so in the unique context of artificial intelligence and large language models. That is its stated answer on GDPR and related issues.

The librarian can report the answer in those terms. Attendees who want to know how Anthropic handles personal data can be pointed to its Privacy Policy, its Data Processing Addendum and its Help Center articles.